A buyer for an outdoor-gear shop needs a 30-day sales estimate on a sleeping bag and suspects that a simple recent average will miss something. The `forecasting` skill in StockPilot, workshop W5 of Code with Claude 2026, sends a case like this to Path B, in which the agent spawns a forecaster subagent rather than computing a rolling mean itself. Path B applies when **any** one of these is true:

- the horizon is longer than 14 days;
- the product's `is_seasonal` flag is 1;
- `promo_next_month` is 1, or the task mentions a promo;
- recent sales show a visible trend break.

A single condition is enough. The buyer's 30-day horizon already exceeds 14 days, so the skill routes the request to the subagent whatever the product flags say.